**Someone told me that a nuclear company cut a 200-day safety analysis down to one day using Claude on Azure. Did that really come up?**

Yes, as a customer's claim. In the announcement of Claude's general availability in Microsoft Foundry, a customer working in the nuclear field said that with Anthropic and Azure it "compressed a safety analysis that would have taken 200 human days into a single day." The figure is measured in human days of work. The same customer explained its choice this way: "Between Anthropic and Azure, we get the best capabilities in the world and we get the best security in the world. And that's exactly what nuclear needs."